**ToolUse block: an instruction that the developer's code carries out**

A ToolUse block in a Claude assistant message is an instruction, not the result of running a function. Through it, Claude states which tool to call and what parameters to use. Execution belongs to the developer's code, which extracts the tool call information from the block and runs the function. In the example from the Claude Academy course on Claude with Google Cloud's Vertex AI, the block names `get_current_datetime`, and the developer's program is what executes that function before sending the result back to Claude.